**Three strings to search for before an upgrade**

A quick audit of request-building code can start with three searches: a disabled thinking setting, a `tool_choice` of `any` or `tool`, and the tool name `computer_20251124`. A hit on either of the first two marks a request that Claude Fable 5.2 refuses with a 400 error, and so does a hit on the third unless the traffic runs on Amazon Bedrock. The same audit works for two source models, because `thinking: {type: "disabled"}`, forced tool choice and that computer use tool are all valid on both Claude Opus 5 and Claude Opus 4.8.